Claude Tag in Slack, a feature for handing Claude work in Slack channels it has been added to, responds to requests inside the thread where they are made. When someone tags @Claude on a request in a thread, Claude does three things there: it posts a checklist, it keeps that checklist updated, and it shares the result.